Unexpected behavior from Claude during a browser task is a reason to report suspected prompt injection. A technical fault or trouble with an account is a matter for Support, while an opinion on a single response can be given with thumbs up or thumbs down in the side panel. Together these are the ways users of the Claude in Chrome extension report issues and give feedback.